An identifier that begins with `tcrt_` names a CA certificate attached to a tunnel in the Tunnels API, a research preview of the Claude API. It is the certificate's unique identifier and is found in the `id` field of the `BetaTunnelCertificate` object. To learn which tunnel that certificate is registered against, read the same object's `tunnel_id` field.